**Q: My staging run passed with zero Claude API errors from a `limited` cloud sandbox. Can I tell my manager we're unaffected by the Managed Agents restrictions?**

Not on that evidence. In Claude Managed Agents, a beta that uses the `managed-agents-2026-04-01` header, what decides whether you need to migrate is whether code inside a `limited` cloud sandbox calls the Claude API at all. The API rejects some of those calls, but before December 14, 2026 it still accepts many of the calls that are subject to the restrictions. A green run can therefore contain calls that are on borrowed time. Compare your sandbox's calls with the documented list of Claude API calls that fail from limited sandboxes, check which organization owns each key, and move the affected calls out before December 14, 2026.